"Do we have to create another key for this?" asks the lead of a small team whose Rust program summarizes ferry-maintenance logs with Claude each night. Its home-made HTTP wrapper accepts only a pasted secret, and it also carries hand-written retry loops and loosely parsed JSON.

The answer with Anthropic's Rust SDK is no. At its public beta launch on December 16, 2026, the SDK accepted three ways to authenticate to the Claude API: an API key, Workload Identity Federation, or a profile from the `ant` command-line tool. The team can pick either of the last two.

The SDK also covered the wrapper's other jobs. It offered typed requests and responses, streaming, structured outputs, retries, pagination, and OpenTelemetry tracing. It installed with `cargo add anthropic`, and minor releases could include breaking changes until version 1.0.